**Protecting code that sits behind a link**

Legacy code reached through a symlink needs its real location denied with `"Edit(//path/to/code/**)"` and made readable with `"additionalDirectories": ["/path/to/code"]`. The reason is that `Edit(/legacy/**)`, the deny rule recommended for the Code Modernization plugin, applies to the path of the link itself, leaving the target's path unmatched. This situation arises when `legacy/<name>` is a symlink, which is exactly what the plugin's `--source` option creates.